For a weekly report, a fitness coaching startup plots member ratings on a chart and wants a marker on each date when the workout assistant's setup changed. Right now someone types those dates in by hand.

If the assistant is an agent in Claude Managed Agents, the dates are available from its version list. An update that changes an agent creates a new version, and the Anthropic Go SDK lists versions with `client.Beta.Agents.Versions.ListAutoPaging` under the `Beta` namespace. Each item has a `Version` number and an `UpdatedAt` timestamp, which `version.UpdatedAt.Format(time.RFC3339)` turns into a string.

```go
iter := client.Beta.Agents.Versions.ListAutoPaging(ctx, agent.ID, anthropic.BetaAgentVersionListParams{})
for iter.Next() {
    version := iter.Current()
    fmt.Printf("Version %d: %s\n", version.Version, version.UpdatedAt.Format(time.RFC3339))
}
if err := iter.Err(); err != nil {
    panic(err)
}
```

Each printed line gives the chart a label (the version number) and a position (the time).